**Our SSH hosts have no internet access. Can we still preinstall the programs that Claude Desktop runs on them?**

Yes. For SSH remote sessions, Claude Desktop runs two programs on the host: a remote server and Claude Code. To preinstall them on Linux hosts, you download both on a separate Linux machine that can reach `downloads.claude.ai` and has `curl`, `gpg`, `zstd` and `jq`. You then copy the files to each host, so the hosts themselves don't need to reach that address.

The preinstalled copies are used when `sshHostProgramsPreinstalled` is `true`. Claude Desktop then uploads neither program and runs both from `/usr/libexec/claude-desktop-ssh`. The key requires Claude Desktop 6.6395.0 or later (6.6395.1 or later on a Mac), and with it on, hosts that aren't Linux are refused.